`claude ultrareview [target]` is a Claude Code subcommand that arrived in version 2.1.120 (April 28, 2026). It was added to run the `/ultrareview` slash command non-interactively, so that CI jobs and scripts could call it. The subcommand printed its findings to stdout, and the `--json` flag switched that to raw output. It exited with code 0 on completion and with code 1 on failure.

```bash
claude ultrareview [target]
claude ultrareview [target] --json
```